The **OTLP endpoint** field under **Telemetry & updates** in the Enterprise Admin Console sets an OpenTelemetry collector for Claude Code terminal sessions. Sessions that export to that collector don't follow your endpoint, protocol, or gRPC certificate variables. Setting `OTEL_EXPORTER_OTLP_ENDPOINT` doesn't redirect them, even in managed settings. To send their data somewhere else, edit the field in the console.